Twenty-four tools, each with a name starting in `get_` or `list_`, appear in the Claude marketplace listing for Remote's connector. No other prefix is used among them. The list opens with `get_personal_information` and closes with `list_employee_documents`, passing through payroll, time off, expenses and contractor invoices on the way. The connector with this tool set is Remote MCP, which connects AI tools to Remote's employment infrastructure.